A history viewer for Claude Managed Agents (beta) might have three screens: a table of sessions, a detail view of one session, and that session's event log. The table and the log both draw on paginated results, so the viewer has to handle more than one page for each. The table is filled by ListSessions (`GET /v1/sessions`), the detail view by GetSession (`GET /v1/sessions/{session_id}`), and the log by ListEvents (`GET /v1/sessions/{session_id}/events`). Python and TypeScript expose them as `client.beta.sessions.list`, `client.beta.sessions.retrieve` and `client.beta.sessions.events.list`.